Biometric data, children or automated decisions send a privacy impact assessment for high-risk processing up to the general counsel or the data protection officer. Customer data processing agreement terms that land outside the team's recorded fallbacks move the negotiation to the general counsel. Unusual scope, a litigation hold or a potential dispute pushes a routine data subject access request above its handler. Anthropic's privacy-legal plugin lists these conditional triggers in the Escalation table of its practice profile template, in the claude-for-legal repository.